**Zoom REST API and GraphQL base URLs**

The Zoom REST API base URL, as given in the API Architecture reference of the Zoom Plugin for Claude, uses HTTPS and carries the API version `/v2` in the path. Every REST request follows this pattern:

```
https://api.zoom.us/v2/
```

Zoom GraphQL does not share that path. It has a separate versioned endpoint:

```
https://api.zoom.us/v3/graphql
```